**Q: I'm new to Anthropic's Operations plugin. Is there something in it for sizing up a vendor, and how do I run it?**

Yes, the `/vendor-review` skill does this. It belongs to the Operations plugin in Anthropic's GitHub repository anthropics/knowledge-work-plugins, a plugin designed primarily for Cowork, Anthropic's agentic desktop application, that also works in Claude Code. The skill evaluates a vendor with a structured analysis covering four areas, namely cost, risk, performance and fit, and it ends in a recommendation.

To run it, type the slash command followed by a vendor name or a proposal. The usage line is:

```
/vendor-review $ARGUMENTS
```

The argument hint for the skill reads `<vendor name or proposal>`, so either one can follow the command.